**Keeping Bedrock requests in one geography with Claude Desktop on 3P**

Keeping Amazon Bedrock requests from Claude Desktop on third-party (3P) within a particular geography depends on the prefix of the model ID. An ID that begins with a geography's prefix, such as `eu.` in `eu.anthropic.claude-sonnet-5`, keeps requests there. An ID that begins with `global.` lets AWS process the requests in any Region. On Bedrock outside the US, the models that carry a `global.` ID are the ones marked **(global)**.